**Worked example: reconciling invoices with Prophecy DataGPT**

This example follows two prompts that Prophecy suggests in the Claude marketplace listing for its plugin, Prophecy DataGPT.

*First request.* The user opens with a reconciliation task:

"Reconcile this month's invoice export against payments in Snowflake and flag mismatches."

The prompt names Snowflake, one of three data platforms that Prophecy lists. According to Prophecy, DataGPT runs everything on the Snowflake, Databricks or BigQuery that a company already owns, and no separate engine is involved.

*Checking the result.* Prophecy says that every DataGPT answer arrives with the workflow and the code behind it, so any number can be checked. In this case the user would have both at hand when looking over the flagged mismatches.

*Second request.* The suggested follow-up changes the matching rule, repeats the work and passes the result along:

"Count anything within $1 as a match, rerun, and share the unmatched list with my AP manager."

The $1 tolerance is stated in ordinary words. That fits what Prophecy claims for business teams generally, which is that they go from raw data to a trusted report in plain language, using their team's definitions. Where the input is a messy, multi-tab Excel workbook, Prophecy says DataGPT turns it into clean tables on the data platform.

*Later runs.* Once a workflow is approved, Prophecy says, it can be rerun on new data the same way every time, or it can be scheduled.